**Valibot or ArkType schemas for Claude's structured outputs (TypeScript, beta)**

A project that already defines its data shapes in Valibot, ArkType or another library implementing Standard Schema can use those schemas to parse structured JSON from Claude with the Anthropic TypeScript SDK. This support is in beta for now, so it does not go through `client.messages.parse()`, the method used with Zod and raw JSON Schema. The call to make is `client.beta.messages.parse()`, and the output format comes from `betaStandardSchemaOutputFormat`, found on a beta import path:

```ts
import { betaStandardSchemaOutputFormat } from '@anthropic-ai/sdk/helpers/beta/standard-schema';
```